**Attributable actions in Claude Tag**

Attribution in Claude Tag rests on Claude having its own account in the team's connected tools. Claude acts under that account, so every action it takes can be traced back to it. The record lives in the tool itself: each tool's own log shows what Claude did and when it did it. This holds for tools connected to a private channel, such as a billing system connected to a private finance channel.